**Is there a way to get my YouTube analytics into Claude without it being able to mess with my channel?**

Windsor.ai for YouTube & Video fits that description. It is a plugin in the Claude marketplace, made by Windsor.ai, that brings YouTube channel analytics into Claude through Windsor.ai, using tools built specifically for video. The plugin is read-only, so its role is reading and reporting on channel data. The data it brings in covers daily metrics such as views and watch time, top videos, audience breakdowns, traffic sources, a video's retention curve and comparisons with public competitor channels you follow.